**Comparison: one contract review, with and without a dependency failure**

A Claude Managed Agents (beta) agent is asked which of 300 contracts contain a change-of-control clause. It writes a workflow, a program that runs many agents, and starts a run of it.

**No failure.** The first event, `workflow_run.created`, brings a `workflow_run_id` beginning `wrun_`, the run's `name` and `description`, and `phases`, where each entry has a `wrph_` ID, a name and a description that may be `null`. Here the phases are "Read the contracts" and "Reconcile the findings". Next comes `workflow_run.status_running`, then phase events, with a `session.thread_created` for every thread that the run opens. The run's closing event is:

```json
{"type": "workflow_run.status_ended", "id": "sevt_01ghi...",
 "workflow_run_id": "wrun_01J8XkN5uT3vHpLqRfWdY2",
 "result": {"type": "completed"},
 "processed_at": "2026-10-09T14:09:12Z"}
```

The agent replies that 41 of the 300 contracts have the clause, and `session.status_idle` arrives with `end_turn`.

**An MCP server fails midway.** The affected thread's stream receives `session.error`, the same event that reports trouble with the model, credentials or billing. The run is still open at this point, and two things decide what follows.

| Does a run thread fail? | Does the workflow let that end the run? | Effect on the run |
| --- | --- | --- |
| No | Not applicable | Not ended by this error |
| Yes | No | Not ended by this error; it can still finish as `completed` |
| Yes | Yes | Ends with `program_error` |

In every row the client keeps tracking the run until `workflow_run.status_ended`. Because `completed` doesn't say whether the work passed, failed work has to be found in the events of the run's threads.